The SDK thread helper for message threads (beta, Claude Messages API) maintains a copy of the full conversation in memory. That copy exists only as long as the helper object does, and the helper writes it nowhere else. In Python, this is the object returned by `client.beta.messages.thread(...)`. An application whose conversation has to outlive its process must keep a separate copy of the messages.